The Voicemails tag of the Zoom Phone API holds 7 operations, according to the endpoint inventory in the rest-api skill of the Zoom plugin for Claude (repository anthropics/knowledge-work-plugins). Two of them list voicemails, one for a user and one for the account. Two return details, either from a call log or by voicemail ID. The remaining three download a voicemail, delete it, and update its read status. Every path is relative to the base URL `https://api.zoom.us/v2`.

```
GET    /phone/users/{userId}/voice_mails
GET    /phone/voice_mails
GET    /phone/users/{userId}/call_logs/{id}/voice_mail
GET    /phone/voice_mails/{voicemailId}
GET    /phone/voice_mails/download/{fileId}
DELETE /phone/voice_mails/{voicemailId}
PATCH  /phone/voice_mails/{voicemailId}
```